The algorithmic-art skill in Anthropic's anthropics/skills repository gives Claude two additions to make when a user wants specific variations of a generative artwork highlighted. One is seed presets: buttons tied to a particular seed, the number that determines a variation, with labels such as "Variation 1: Seed 42" and "Variation 2: Seed 127". The other is a "Gallery Mode" that shows thumbnails of multiple seeds side by side. Both go within the same single HTML artifact.